**Going back to yesterday's conversation**

Oskar, a graduate student, is using Claude Code to tidy a plotting script when his supervisor asks about the data-cleaning work from the day before. That discussion lives in a different conversation. His habit has been to retype the background from memory into whatever conversation is open.

The `/resume` slash command switches conversations from within Claude Code. It arrived in Claude Code 1.0.27, released on June 18, 2025. Oskar types it at the prompt of his current conversation:

```
/resume
```

He moves to the data-cleaning conversation without leaving the program, and he can run `/resume` again to switch back to the plotting work. Versions before 1.0.27 do not have this slash command, and `claude --version` reports the installed version.